**Migrating a human-reviewed agent to Claude Fable 5.1. Reviewers take several minutes per step. I was going to set the 1-hour prompt cache and forget it. Fine?**

For pauses measured in minutes, Claude Fable 5.1 and Claude Fable 5.2 do better on the 5-minute cache refreshed by keep-alive requests; their cache reads cost 0.025x the input price. Choose the 1-hour duration when pauses run toward an hour and few go past it.

Anthropic's figures come from Fable 5.2. Keep-alive was about 4.5% to 19% cheaper than the 1-hour cache, with 10% of turns paused and with a 6-minute pause before every turn. The 1-hour cache led only when a 45-minute pause preceded every turn, by about $0.12 USD over a session of 5 bug reports.